**A helper that keeps its own notes without reminders**

Hana maintains an open-source charting library and ends most requests to her Claude Code helper with "and please write down what you learned." On busy days she forgets, and the reasoning behind a design decision goes unrecorded.

A Claude Code subagent, a specialized assistant defined in a markdown file, can have persistent memory through the `memory` frontmatter field. When memory instructions are written directly in that markdown file, the subagent proactively maintains its own knowledge base. Hana adds this text to the file:

```markdown
Update your agent memory as you learn the team's preferences, project
constraints, and the reasons behind key decisions. This builds up
institutional knowledge across conversations. Write concise notes about
what you learned and why it matters.
```

Auto memory has to stay on. Turning it off with `autoMemoryEnabled` or `CLAUDE_CODE_DISABLE_AUTO_MEMORY` leaves the `memory` field without effect.